**Seeing who is blocked right now**

*Quick one for a Claude apps gateway admin: can I tell who's currently locked out by a spend limit without waiting for them to complain?*

You can, from the **Apps gateway admin** page, which members of `admin_groups` reach through Claude Desktop's account menu. In Claude Desktop 20.10192.0 or later, the page shows how many users a spend limit is blocking at the moment. Click that number to get the list of those users.

This also depends on the gateway: the count appears only if your Claude apps gateway's version supports it. If you don't see a number, check both your app version and the gateway's version.